Building confidence in an approval policy before it gates merges is the reason Anthropic gives for a two-step rollout. Most customers, Anthropic recommends, should begin in observe-only mode and only later set branch protection to demand the agent's green light on pull requests. The agent this advice concerns is Claude Approvals, a beta part of Claude Ship, which Anthropic announced on November 23, 2026.